**`CLAUDE_CODE_DISABLE_STREAM_DAMAGE_CHECK` in Claude Code**

`CLAUDE_CODE_DISABLE_STREAM_DAMAGE_CHECK` set to `1` turns off a check on streamed responses in Claude Code. The check fails a streamed response whenever a stream event's name is damaged or missing. Disabling it carries a risk: a tool call can then run on incomplete input. The variable works in Claude Code v2.1.337 or later.

```bash
export CLAUDE_CODE_DISABLE_STREAM_DAMAGE_CHECK=1
claude
```